Code running in a Claude Managed Agents (beta) cloud sandbox can be given access to specific hosts for requests of any kind, apart from Go's module services. The setting that does this is `allowed_hosts`, one of three available under `limited` networking. If the goal is to add a site for web search or web fetch, the two remaining settings are no help: no hosts for those tools come from `allow_package_managers` or from `allow_mcp_servers`.